Upgrading dependencies is on this week's list for the team behind a bike-rental kiosk assistant. Their TypeScript code wraps a dock-availability tool in an odd-looking object spread, and someone wonders whether it can be tidied.

That spread turns on eager tool-input streaming, which makes the Claude API send a tool's arguments as they are generated. Where the flag goes depends on the installed `@anthropic-ai/sdk` release. Before 0.136.0, it is spread onto the object that `betaZodTool` returns. From 0.136.0 onward, `betaZodTool` takes it as an option, so the tidy-up can follow the upgrade.

```typescript
const spec = {
  name: "check_dock",
  description: "Count bikes available at a dock",
  inputSchema: z.object({ dock: z.string() }),
  run: async ({ dock }: { dock: string }) => `4 bikes at ${dock}`,
};

// Before 0.136.0
const oldStyle = { ...betaZodTool(spec), eager_input_streaming: true };

// 0.136.0 and later
const newStyle = betaZodTool({ ...spec, eager_input_streaming: true });
```

The helper is imported from `@anthropic-ai/sdk/helpers/beta/zod`.